**The price of running tools on infrastructure you control**

Gaining control over where a Claude Managed Agents (beta) agent runs its tools means losing some conveniences. The preinstalled runtimes and packages are gone. Vaults no longer supply environment variable credentials. Repository skill discovery stops, and so do the `github_repository` and `file` session resources. Each of these four belongs to the cloud environment that Anthropic manages, and none of them works in the option you run yourself, the self-hosted sandbox.